A construction firm picked its site-planning channel for a Claude trial and turned on **Enable Claude Tag in this channel**, but Claude doesn't respond. The channel includes a freelance surveyor who joined as a Slack guest.

By default, Claude Tag is off in any channel that includes a Slack guest, so the channel's switch alone isn't enough. The administrator opens the channel's page under **Claude's access > Channels**, goes to the **Advanced** tab, and sets **How should Claude work in channels with guests** to **Full access** or **Channel only**.

The same extra step is needed when the chosen channel is a Slack Connect channel, meaning one shared with another company, such as a channel the firm runs with a supplier. The setting has the same name and the same two values there.